`new_tab` gets its confirmation text from a template that the Claude API completes: `Created new tab with tab_id: {tab_id}, URL: {url}. It is now the current tab.` In the browser use tool (`browser_toolset_20260801`), both placeholders are read from the entry marked `active: true` in the `tabs` array of your `browser_state` tab report. Give that entry the address the tab was opened at, for instance `about:blank`, and not an address it redirects to afterward. Results of later calls describe the tab with whatever URL it has by then.